`ToolTimeout` and `max_concurrent_calls` adjust two behaviors of the Claude Managed Agents SDK session tool runner, which executes custom tools in Python, TypeScript and Go. A call gets 325 seconds, and `ToolTimeout` changes that in Go. Calls run one at a time, so raise `max_concurrent_calls` when async tools or subagents are in use and your tools can overlap. Separately, a tool that was running when the process died runs again, so each tool has to be safe to repeat.